**`OfContainer` and three other renamed Go fields without constructors**

`OfContainer` is the latest Claude Go SDK spelling of `OfContainers` in beta unions, while `MessageCreateParamsContainerUnion` retains `OfContainers`. Three more beta union fields lose a stray `s`, and none of the four has a constructor in v2:

| Older v2 | Latest |
| --- | --- |
| `OfBetaManagedAgentsMultiagentSelfs` | `OfBetaManagedAgentsMultiagentSelf` |
| `OfBetaManagedAgentsAgentWithOverridess` | `OfBetaManagedAgentsAgentWithOverrides` |
| `OfBetaManagedAgentsModelConfigsEffortBetaManagedAgentsEffortLevel` | `OfBetaManagedAgentsModelConfigEffortBetaManagedAgentsEffortLevel` |

If Go reports one of these names as `undefined` or an `unknown field`, try the other spelling.